`certificates.serverCertSecret` is the Helm value that points the proxy of a Claude Enterprise MCP tunnel at a server certificate that you issued. It belongs to the "Your own server certificate" option and comes after the certificate check passes. Replace the `certificates` block in `values.yaml` with:

```yaml
certificates:
  serverCertSecret: tunnel-tls
```

From the directory that holds the certificate and its key, create the Secret that the value names:

```bash
kubectl -n mcp-tunnel create secret generic tunnel-tls \
  --from-file=tls.crt --from-file=tls.key
```

An install with a name other than `mcp-tunnel` uses its own name as the namespace.